The **Import…** button in Claude Desktop opens the dialog for importing your data from Claude for Government Web, the web app. To reach it, open **Settings**, then go to the **Import & export** page. You start the import yourself, and you can do it whenever you are ready.